Replaying a saved conversation through a different account can cost it its earlier reasoning on Claude Mythos 5.2. Two routes avoid the loss: use the account where the conversation was first generated, or use an account linked to it. The cause is how the API treats `claude-mythos-5-2` thinking blocks: those produced by another account are dropped from the request.